**My instinct is strictness: a label we can't read means a refused upload. Any downside on our Inference hooks server?**

Yes, harmless files get caught. With Inference hooks file checks (beta, Claude Enterprise), `unreadable` means the file can hold a Microsoft Purview sensitivity label that Anthropic couldn't read. Denying that answer refuses old Office files that have no label. It also refuses encrypted newer Office files and PDFs that need a password or key, if they have no readable label, plus damaged files and files with any other `unreadable` reason.

Allowing the answer has its own cost. A person can cause `unreadable`, for example by encrypting a file, and that file then gets past your label rule. Your rule has to state which outcome it takes.